Claude Managed Agents is affected in two ways when Anthropic Human Review, the review of automated safety monitoring findings by a small Anthropic team, is turned off for a workspace. Its dreams don't run in any workspace with the review off. Its sessions can be stopped as well, and this applies to existing sessions as much as to new ones.